**Logging or blocking shell commands that run as a Claude Code skill loads**

Some shell commands in Claude Code execute during the loading of a skill, after clearing a permission check. These are called injected commands, and they go unseen by PreToolUse hooks, which respond to Claude's tool calls. Recording or stopping them takes a hook on a separate event built for this case, named PreSkillShellCommand.